With Abency, a plugin that connects Claude to a marketing agency, users can query Google Search Console from Claude. Its marketplace listing shows four tools that begin with `gsc_`, matching the initials of Google Search Console: `gsc_keyword_positions`, `gsc_list_sites`, `gsc_search_analytics` and `gsc_top_queries`. The queries are made in natural language, and no dashboard has to be opened.